"Where do I put the instructions and the tool list?" asks Tomás, who is building his first hosted agent for an online marketplace. He has been looking for a way to pass them each time he starts a run.

In Claude Managed Agents, those settings belong to the agent. The agent object holds `model`, `system` (the system prompt) and `tools`. The session is a separate object that references the agent and provisions the sandbox. The Python SDK calls in the Claude Cookbook's MongoDB Atlas fraud-review example, which use the `client.beta` namespace, show the split:

```python
agent = client.beta.agents.create(
    name="MongoDB Atlas fraud reviewer",
    model=MODEL,
    system=SYSTEM,
    tools=TOOLS,
)
session = client.beta.sessions.create(
    agent={"type": "agent", "id": agent.id, "version": agent.version},
    environment_id=environment.id,
    title="Fraud review",
)
```

Tomás defines his model, prompt and tool list when he creates the agent. His session call carries a pointer to that agent, the id of an environment created earlier, and a title.